Priya maintains a web service and runs four slow checks before every release, one after another. She wants one Claude Code slash command that starts them together and hands back one report.

The advanced-workflows reference of the command-development skill, part of the plugin-dev plugin in Anthropic's claude-plugins-official repository, calls this the Parallel Execution Pattern: one command coordinates multiple simultaneous operations. Its template begins like this:

```markdown
---
description: Run comprehensive validation
allowed-tools: Bash(*), Read
---

Running validations in parallel...

Starting:
- Code quality checks
- Security scanning
- Dependency audit
- Performance profiling

[Poll each process and report progress]
```

After the four jobs start, the template polls each process so Priya can see progress. Once everything finishes, it gives a summary with one line per check, such as `Security: WARN (2 minor issues)`, followed by a details block holding the collated results from all checks.